A developer building a question screen for a Claude Agent SDK application can size it around two ranges. Every question from Claude offers between 2 and 4 options, and a single request contains between 1 and 4 questions. An "Other" choice for free text is something the app adds after Claude's options. These ranges are the limits of each `AskUserQuestion` call.